**Q: We just moved an internal MCP server from plain HTTP to TLS. Is changing `http://` to `https://` in the Claude Enterprise MCP tunnel route enough?**

It isn't. A route whose internal URL starts with `https://` also needs one of two proxy settings: `include_system_cas`, or a `ca_file` that you mount into the proxy. Set one of them along with the scheme change.

The URL format stays the same for either scheme. It is `scheme://host:port`, and it can't carry a path. In `config/mcp-proxy.yaml` on Docker Compose, a valid entry looks like this:

```yaml
routes:
  tickets: https://tickets-mcp.example.corp:8443
```

A value such as `https://tickets-mcp.example.corp:8443/v1` breaks the rule because of the trailing `/v1`. Update the port too if the server's TLS listener uses a different one.